**Somebody on our infra channel claimed that Claude can't stream at all through `bedrock-runtime`. True?**

That claim goes too far. Amazon Bedrock's `bedrock-runtime` endpoint does support streaming through the Messages API, and it does so for all Claude models. What your colleague probably ran into is the wire format. Claude streaming normally uses server-sent events (SSE), the `event:` and `data:` lines that deliver a response piece by piece, and `bedrock-runtime` does not stream plain server-sent events. So incremental output is available there, but code that assumes raw SSE text on the connection is making an assumption that this endpoint doesn't meet. The caveat is attached to the `bedrock-runtime` endpoint specifically; the separate Amazon Bedrock platform listing has streaming available without that note.